**The `acceptEdits` permission mode in the Claude Agent SDK**

`acceptEdits` is a permission mode value that auto-accepts the agent's file edits without prompting. The option is named `permission_mode` in the Python SDK and `permissionMode` in the TypeScript SDK:

```python
options = ClaudeAgentOptions(permission_mode="acceptEdits")
```

```typescript
const opts = { permissionMode: "acceptEdits" as const };
```

File checkpointing scripts set it next to `enable_file_checkpointing=True` (Python) or `enableFileCheckpointing: true` (TypeScript). The permission mode handles approval of edits, while checkpointing is the separate setting that tracks changes for a later rewind.